`<organization ID>/review-cases/` and `<organization ID>/review-notices/` are the paths to watch in a Google Cloud Storage Case bucket for Enterprise Frontier Safeguards (beta). In a bucket set up with the Terraform file from the Claude Console, every path begins with a folder named after your Anthropic organization ID. For alerts on new Safety Cases (Anthropic's requests to investigate messages) and Safety Notices, list both paths on a schedule with the JSON API's `Objects: list` method and alert on each new object.